Getting back to a tracker, quiz or other custom artifact that Claude built earlier is possible on the web, in the desktop app and in the mobile app. Besides appearing next to the conversation at the time it is made, the interactive page is also saved for later use. The place to look for it is the Artifacts page in the sidebar.